Everything that Claude for Foundation Models depends on is in beta, and so is the Swift package itself. It runs on iOS 27, macOS 27, visionOS 27 or watchOS 27, and projects are built with Xcode 27. Those four operating systems qualify because their Foundation Models framework supports server-side language models, which is how the package presents Claude. APIs might change during the beta.